**Claude Managed Agents: two uses, three conditions**

Claude Managed Agents serves two kinds of work on Claude Platform. For building an agent, it is the default surface. For a large job that is not an agent and repeats one step over many items, it is an alternative to the Messages API, which can also run such a job. Three conditions apply: the product is in beta, it is not offered on every platform, and files have to be uploaded or a GitHub repository mounted.